Developers keep messaging Elena, their internal tools lead, to say that Claude Code stopped mid-task with an API error. She collects screenshots in a chat thread and tries to guess whether the cause is the same each time.

Her company runs these cloud sessions in a Claude Code self-hosted environment (public beta on Team and Enterprise plans), so the runner process on each host can do the tally. With Claude Code v2.1.341 or later, the runner's `GET /metrics` endpoint serves the Prometheus counter `claude_code_self_hosted_runner_turn_api_errors_total{error_kind}`. It counts turns that ended on an API error and separates them by kind, with values such as `claude_code_version_too_old`, `tls_untrusted_ca`, `429`, or `5xx`.

Elena graphs the counter by its `error_kind` label and can see which kind is rising without asking anyone for a screenshot. Any runner older than v2.1.341 needs an upgrade first.